Ingrid, an IT administrator, pushed the environment variable `CLAUDE_CODE_ENABLE_FEEDBACK_SURVEY_FOR_OTEL` to developers' machines last week. She wants proof that it took effect without logging in to each laptop. Her first query compared a field with the text `"true"` in quotes.

Claude Code reports the override in the OpenTelemetry event `claude_code.feedback_survey`, logged when a session quality survey is shown or answered. The attribute `enabled_via_override` is `true` when `CLAUDE_CODE_ENABLE_FEEDBACK_SURVEY_FOR_OTEL` is set, and filtering on it is the way to confirm the override is applied across a fleet.

Two details shape her query. The attribute is emitted as a Boolean, not a string, so she compares it with Boolean `true` rather than quoted text. It is present on `session` survey events, those from the "How is Claude doing?" rating prompt, so she also filters `survey_type` to `"session"`.